When members of a Claude Enterprise organization upload files on claude.ai, some of those uploads can be allowed or denied by the organization's AI security server, an HTTPS service run by the organization or its vendor. The server sees the file's details and, if an Owner turns on **Send file content**, the whole file. The check runs on Anthropic's servers before the file is stored, and some uploads fall outside its coverage. This capability, currently in beta, is the file checks feature of Inference hooks.